# Annotated Timeline: A Two-Phase Run That Hits the Session Budget

Suppose a Claude Managed Agents (beta) session was created with a budget, and its agent starts a dynamic workflow run over several hundred product manuals. One possible event sequence on the primary thread's stream follows.

1. **`workflow_run.created`.** Its `phases` field lists what the workflow declared, here two phases named "Extract" and "Compare". Every entry has an `id`, a `name` and a `description`. The client saves the list.
2. **`workflow_run.status_running`.** The payload is `workflow_run_id`, and the meaning is that the run is executing. This can come a while after step 1. Had the run been idle from the start, `workflow_run.status_idle` might have come first.
3. **`workflow_run.phase_started`.** The event supplies `workflow_run_id` and `workflow_run_phase_id` without a name. The client finds "Extract" by matching the id against the saved list. Today the id is always in that list, but the client shows the raw id if it isn't.
4. **`workflow_run.status_idle`.** The session reached its budget and the run paused, though the event doesn't state the cause.
5. **`workflow_run.status_running`, a second time.** The developer raised the budget (the amount is in cents, so a `max_list_cost.amount` of `"25000"` is $250.00). Each resume after a budget pause repeats this event. A resume after an interrupt might not.
6. **`workflow_run.phase_ended`.** Along with `workflow_run_id` and `workflow_run_phase_id`, it carries `phase_started_id`, which ties this end to the start in step 3.
7. **The "Compare" phase** starts and ends the same way, and `workflow_run.status_ended` closes the run.

The phases ran singly and in list order, as they do today. The API doesn't promise this, so the client should tolerate several open phases and listed phases that never start.